**The PHP 8.1 function rule in the anthropic-sdk-php REVIEW.md**

`REVIEW.md` in anthropics/anthropic-sdk-php tells reviewers to report as "Important" any call to a function added after PHP 8.1. The Anthropic SDK for PHP supports PHP 8.1, while its continuous integration (CI) runs PHP 8.3. The file gives these examples:

```
ini_parse_quantity()
json_validate()
str_increment()
mb_str_pad()
array_find()
array_any()
```